Wanting a real-estate assistant to search every regional subdomain of a listings site, a developer writes `*.example.com` in the web search tool's allow list. The Claude API answers with a 400 `invalid_request_error`.

In `allowed_domains` and `blocked_domains`, the fields that decide which domains Claude's web tools may reach, an asterisk can appear only in the path after the domain. `example.com/*` and `example.com/*/articles` are accepted. `*.example.com` and `ex*.com` put the wildcard inside the domain name and are invalid. Badly formed domains are refused at request time, which explains the error.

No wildcard is needed for this goal, since a plain `example.com` already includes its subdomains:

```json
{
  "type": "web_search_20250305",
  "name": "web_search",
  "allowed_domains": ["example.com"]
}
```

Path patterns are useful for web search only, because web fetch never matches an entry that has a path.